**`qs` and the Anthropic TypeScript SDK**

`qs` was a dependency of the Anthropic TypeScript SDK (anthropic-sdk-typescript) until version 0.5.7, released on 2023-07-19, removed it as unneeded. A dependency is a package that the SDK relies on. The removal was one of three features in that release; the others were a flexible enum on the model param and the export of the `ClientOptions` interface.